**Limits of tres-invoice-bill-matching: bulk matching and payments**

The `tres-invoice-bill-matching` skill in the TRES Finance plugin for Claude Code matches TRES ledger transactions to ERP invoices and bills, but two related tasks fall outside it. Bulk matching, meaning many-to-many matching, is not yet supported by the skill. Sending payments, through `sendBillPayment` or `sendInvoicePayment`, is treated as a separate workflow. If a user asks for either, the skill tells Claude to redirect the request politely.